Revoking an unused certificate may be the first move when a Claude Enterprise MCP tunnel install is pointed at the correct tunnel and its certificate authority (CA) was created by the setup component. It is needed when **Certificates** on that tunnel lists two other CAs that aren't revoked, because the CA must fit under the tunnel maximums. The next item to request from an Owner or Primary Owner is a setup token. Research preview tunnels follow this only from release 3.0.0.